**Q: My Claude Managed Agents session has async tools on. When a tool-use event shows up in my Python client, how do I know what to do with it?**

Read `event.evaluated_permission` the moment the event arrives. Async tools let the agent keep working while calls run, so an idle event might never come to prompt you. Three event types matter: `agent.tool_use`, `agent.mcp_tool_use` and `agent.custom_tool_use`. With `"ask"`, start a thread that gets an approval. With `"allow"` on a custom tool (one your own code runs), start a thread that runs it. A `"deny"` call is never run.

```python
import threading

# confirm and run are your approval and tool-running functions
if event.type in ("agent.tool_use", "agent.mcp_tool_use", "agent.custom_tool_use"):
    is_custom = event.type == "agent.custom_tool_use"
    if event.evaluated_permission == "ask":
        threading.Thread(target=confirm, args=(event,), daemon=True).start()
    elif event.evaluated_permission == "allow" and is_custom:
        threading.Thread(target=run, args=(event,)).start()
```

For a custom `"ask"` call, the run comes later, once the server echoes your confirmation.